To get a model to draft a Claude Code plugin agent, the request has to say what to produce. The model is asked to pull out the core intent and responsibilities, design an expert persona for the domain, create an identifier, and write a description with triggering conditions. It must also write a system prompt that covers behavioral boundaries, specific methodologies, edge case handling, output format and a "When to invoke" section of 2-4 trigger scenarios as prose bullets. That request is the AI-assisted generation prompt in the plugin-dev toolkit's agent-development skill.